**Q: Security review question: what is the escalation path when a Claude Enterprise MCP tunnel trusts a certificate authority that no one recognizes?**

There are two stages. First, work with an Owner through the "Revoke an unused certificate" procedure. It begins by ruling out an innocent explanation: an old certificate authority (CA) that one of your installs still serves.

Second, if that check leaves the CA unexplained, follow the procedure for responding to a compromised MCP tunnel as well. That second stage applies even when the Owner has already revoked the CA, so don't close the review at revocation. This situation can surface when an Owner compares your installs' CA fingerprints with **Certificates** on the tunnel's page after a setup token is revoked.